**Portability note: one refusal check for a multi-cloud Claude deployment**

A team that reaches Claude through more than one provider can share its refusal-handling rules. Refusals and fallback troubleshooting has stable support on these platforms:

- Claude API
- Amazon Bedrock, and Amazon Bedrock (bedrock-runtime)
- Claude Platform on AWS
- Claude Models on Google Cloud (Anthropic managed)
- Claude Models on Google Cloud (Google managed)
- Microsoft Foundry

The supported models are `claude-haiku-5-5`, `claude-sonnet-5-5`, `claude-sonnet-5-6`, `claude-opus-5`, `claude-opus-5-5`, `claude-opus-5-6`, `claude-mythos-5`, `claude-mythos-5-1`, `claude-mythos-5-2`, `claude-fable-5`, `claude-fable-5-1`, and `claude-fable-5-2`.

The shared rule is that `stop_reason` decides whether Claude declined. This Python helper takes a response already parsed into a dictionary:

```python
DECLINED_TEXT = "This request was declined. Try rewording it."

def is_refusal(message):
    return message["stop_reason"] == "refusal"

def for_display(message):
    if is_refusal(message):
        return DECLINED_TEXT
    return message["content"]
```

The helper ignores `category` and `explanation` on purpose. A refusal that maps to no named category has `null` in both, and sending the request again doesn't populate them. A test such as "category is present" would miss those refusals, and showing `explanation` directly would show nothing, which is why `DECLINED_TEXT` exists.

Batch processing needs the same test. A refused batch request is reported with the result type `succeeded`, so an error count of zero says nothing about refusals. Apply the `stop_reason` check to every succeeded result, set aside the requests that were refused, and resubmit them.